`quickdesign spy add` is the command in the QuickDesign CLI (`@quickdesign/cli`, whose plugin is in the anthropics/claude-plugins-community repository) that registers a brand missing from Spy Brands, QuickDesign's competitor ad library.

```bash
quickdesign spy add <facebook-input> --human
```

The call costs 0 credits, since it is a server-side Meta API call. It takes about 10 seconds because the Meta Ad Library scrape blocks the response. While it waits, the CLI prints a one-line "fetching first ads" notice to stderr, and that message appears even in auto mode.